**Making new data readable by existing skills**

A connector that returns data in its own shape "has moved the problem, not solved it," according to Anthropic's Claude for Manufacturing plugin. The remedy is to place every needed field into the shared consolidated dataset schema, such as closed-job cost into the actual-cost columns of `production_work_orders`. Some fields fit nowhere. Claude then reports the gap and halts, leaving two outcomes: a version bump that adds the field to the contract, or exclusion. Promising "no downstream skill changes" for an unreadable field is forbidden. All of this is Step 9 of the `custom-connector` skill.